**Does the delivery location decide who sees a case?**

Writing onboarding notes for new reviewers, the tech lead of an event-planning chatbot types, "Safety cases live only where we have them delivered." A colleague asks whether that's accurate.

It needs correcting. In Enterprise Frontier Safeguards (EFS), which is in beta, Anthropic keeps its own record of Safety Correspondence no matter where your Safety Cases are delivered. Safety Correspondence means Safety Cases, Safety Notices, and the Safety Case Responses your team writes. Authorized Anthropic personnel can read that record.

Prompts and responses are absent from it, so the chatbot's conversations with event hosts aren't part of what those personnel see there. A better sentence for the notes would read: "Anthropic also holds a record of cases, notices, and our responses to cases, without any conversation text." Choosing your own bucket for Safety Cases doesn't remove that record.